**Quarterly audit worksheet for MCP entries in self-hosted Claude Managed Agents**

Open the settings file, find the `mcp` section, and answer four questions. The section controls which Model Context Protocol (MCP) servers, the servers that give agents tools in other systems, your self-hosted server may contact.

**1. Does each allowed host that runs other services carry a port?** An `mcp.allowed_hostnames` entry such as `mcp.example.com:443` names one. With a bare hostname, anyone able to save an agent can aim it at any port on that host. Entries in `mcp.private_hostnames` follow the opposite rule and are written with no port.

**2. Do you still control the DNS records of every private hostname?** A private name, one resolving into `10.0.0.0/8`, `172.16.0.0/12`, or `192.168.0.0/16`, sits in both lists:

```yaml
mcp:
  allowed_hostnames:
    - mcp.internal.example.com
  private_hostnames:
    - mcp.internal.example.com
```

Whoever holds those records can direct your server to other private addresses in your network, so a name whose DNS has passed to someone else no longer qualifies.

**3. Is each IP address entry justified?** An address in `mcp.allowed_hostnames` is the method for an MCP server in another address range, or one whose DNS you don't control. Confirm that the agent's MCP server URL uses the address and that the MCP server's certificate includes it. Confirm too that you trust your other allowed MCP servers, since they can redirect requests to that address.

**4. Are the agents' URLs HTTPS?** The MCP connector adds the URL to an agent after the host is allowed and the change applied. Only a loopback address is exempt from HTTPS.

Apply the change after any edit.